One page of notes was enough when a beekeeping cooperative's app only had Claude log hive inspections. Members now want help with swarm control, honey grading and winter preparation, and the developer worries that starting small was a dead end.

Agent Skills are built to grow this way through progressive disclosure, which means bundled content is loaded by Claude only when needed. A basic Skill is a lone `SKILL.md` file holding YAML frontmatter metadata and Markdown instructions. As it grows, it becomes a directory, and `SKILL.md` turns into an overview that points Claude to detailed materials, like the table of contents in an onboarding guide:

```markdown
## Topics

**Swarms**: See [swarms.md](swarms.md)
**Honey grading**: See [grading.md](grading.md)
**Wintering**: See [wintering.md](wintering.md)
```

A question about honey grading leads Claude to that file, and the swarm and wintering guides can stay unread.